A freelance web developer spends much of her day talking through code with Claude. When she considers adding a third-party library to a client project, she has to leave the conversation and check the library somewhere else. She would like the check to happen where she already works.

Socket is a plugin listed in the Claude marketplace at claude.com/marketplace/plugins/socket. The listing describes it as the "Socket MCP server for scanning dependencies." Dependencies are the outside packages that a project relies on. MCP stands for Model Context Protocol, which is what the extension is built on. According to the listing, the server brings real-time dependency scanning directly into Claude, so the developer can have a library examined in the same place where she discusses her code. The listing page offers an "Add to Claude" link.